**I looked for a ready-made NAIC connector for Claude after seeing the reserve review example. Where does it come from?**

The NAIC connector in Claude Academy's reserve review workflow is one that your own organization provides. It is a custom remote MCP server, meaning a data source exposed through the MCP open standard, and your team hosts it. The walkthrough assumes that your organization already runs its NAIC data source this way.

Once the connector is on in your conversation, Claude uses it to pull your prior filings and the latest state bulletins. In the example Q1 review for Personal Auto BI, the prompt asks Claude to fetch the FY24 filing and any new bulletins from NAIC, and Claude then flags development factors and tail assumptions that look off compared with the prior period.